"Quick Probes" is step 6 of the Zoom plugin's Video SDK Android runbook in Anthropic's `anthropics/knowledge-work-plugins` repository. It consists of three short checks on a Zoom Video SDK Android integration:

- Token issuance and the join flow succeed once end-to-end.
- Audio/video publish-subscribe operations complete with the expected callbacks.
- Leave/rejoin works without leaked listener or stream state.

The probes follow the runbook's five confirmation steps and precede its fast decision tree.